**Q: Isn't the code execution tool optional with Claude Skills? I removed it to slim down my request and got a BadRequestError.**

It is mandatory. According to the Claude Cookbook's "Introduction to Claude Skills" (October 2025), a Claude API request that uses Skills must include the code execution tool. Sending the `skills-2025-10-02` beta without it returns:

```
BadRequestError: Skills beta requires the code_execution tool to be included in the request.
```

Put the tool back in your Python SDK call:

```python
response = client.beta.messages.create(
    model="claude-sonnet-4-6",
    max_tokens=4096,
    container={"skills": [{"type": "anthropic", "skill_id": "pptx", "version": "latest"}]},
    tools=[{"type": "code_execution_20250825", "name": "code_execution"}],
    messages=[{"role": "user", "content": "Create an executive summary presentation with 3 slides about Q3 results"}],
    betas=["code-execution-2025-08-25", "files-api-2025-04-14", "skills-2025-10-02"],
)
```

Files that a skill produces are created in Claude's code execution environment, which this tool provides.